`ant apply`, a CLI command, is the recommended route for defining agents and environments in Claude Managed Agents (beta). The definitions are written as files, kept under version control, and synced by running the command. Creating them in code remains possible, for instance with `client.beta().agents().create(...)` and `client.beta().environments().create(...)` in the Rust SDK. Projects that must do it that way should make those calls during setup and store the IDs that come back.